The Claude Tag API, which reads and changes Claude Tag settings on Slack channels and workspaces, is limited by account type. It is in beta for Claude Enterprise. Anthropic's announcement of October 23, 2026 said of it, "It isn't currently available to Claude Console organizations," a statement that reflects availability on that date.